`sandbox.autoAllowBashIfSandboxed` lets Claude Code run most sandboxed Bash commands without a permission prompt, but in v2.1.345 and later it doesn't approve commands in auto mode, the permission mode in which a classifier reviews actions. It can still have one effect there. If `permissions.blockReadsOutsideWorkingDirectories` is also on, the setting can change whether you or the auto mode classifier reviews a command that reads outside your working directories.